A contractor joins a web team and is told to start each task in its own copy of the repository so that parallel Claude Code sessions don't collide. She notices `create_worktree.md` in `.claude/commands` and wonders whether she has to open it and paste its contents somewhere.

That file is a custom slash command for Claude Code, and she runs it with a name as the argument. It creates a Git worktree, a complete copy of the project in a separate directory with its own branch:

```
/project:create_worktree feature_a
/project:create_worktree develop
```

The first line creates a worktree named "feature_a", and the second creates one named "develop". One file serves both cases because its prompt references `$ARGUMENTS`, which is replaced with whatever she types after the command.